Kwame ran a batch of DeepSearchQA questions to test how his agent copes when its history is condensed partway through. His logs show that almost none of the runs were ever condensed, and he suspects a broken setting.

The result is consistent with the Claude Cookbook's agentic search harness, which runs `claude-sonnet-5-5` on the Claude Messages API. The harness uses the BrowseComp configuration, with a 3M-token task budget, so that server-side compaction is meaningful. Compaction is the beta feature that summarizes the conversation once input tokens reach a trigger. On DeepSearchQA, most questions still finish well under 1M tokens and never trigger it.

```python
OUTPUT_CONFIG = {
    "effort": "max",
    "task_budget": {"type": "tokens", "total": 3_000_000},
}
BETAS = ["compact-2026-01-12", "task-budgets-2026-03-13"]
```

To see which runs did compact, Kwame can look in his Python responses for content blocks whose `type` is `"compaction"`.